# Design note: what a device does during a marketplace move

In Claude Desktop on 3P, an administrator can point a plugin marketplace (a `marketplace.json` catalog of plugins) at a new source without losing users' plugins. The method requires Claude Desktop 3.6556.1 or later on every device and unchanged marketplace and plugin names, and it replaces the old `allowedPluginMarketplaces` entry with one whose `expectedName` holds the marketplace's name. A device that receives this configuration can respond in the following ways.

| Situation | Installed plugins | What ends it |
| - | - | - |
| The new source syncs | Stay installed | Nothing is needed |
| The device can't fetch the new source or rejects it | Stop loading on that device | The device fetches the new source |
| An entry is dropped as invalid | Keep loading from the old source | The administrator fixes the entry |

**A successful sync.** Plugins are matched by name, so each one runs whatever the new source lists under that name. The new entry's `installationPreference` takes effect.

**A failed or rejected fetch.** The **Plugins** page explains the failure in a banner. As with any marketplace that fails to load, fixing the cause on the device and clicking **Retry** in that banner brings the marketplace's plugins onto the page, and the app doesn't need a restart. One exception concerns older installs: users may have to reinstall a plugin that a Claude Desktop version before 1.44121.0 installed.

**An invalid entry.** When Claude Desktop drops an entry in `allowedPluginMarketplaces` as invalid, the move doesn't proceed. It waits for a corrected entry, and users go on working with the plugins already installed from the old source.